To keep weekend runs from stalling, a developer at a dental supply wholesaler wrote a shortcut that says yes whenever the inventory agent stops to ask. That shortcut should go. With `permission_policy: {type: "auto"}` in Claude Managed Agents, a tool call can pause for approval, and the application's event-stream loop supplies the answer. An unattended run answers `deny`; approving every paused call with `allow` is never correct. In the Ruby SDK, given an open `stream` for the session:

```ruby
stream.each do |event|
  case event.type
  in :"agent.tool_use" | :"agent.mcp_tool_use"
    if event.evaluated_permission == :ask
      client.beta.sessions.events.send_(
        session.id,
        events: [{
          type: "user.tool_confirmation",
          tool_use_id: event.id,
          result: "deny"
        }]
      )
    end
  in :"session.status_idle"
    break unless event.stop_reason.type == :requires_action
  in :"session.status_terminated"
    break
  else
    # ignore other event types
  end
end
```

On weekdays, a person or the developer's own rule can choose between `"allow"` and `"deny"` per call.